**`external_storage_in_use` on a delete request**

`external_storage_in_use` is the `error.details.error_code` of a failed Admin API delete for an External Storage that a workspace has used. An External Storage is Anthropic's record of your Google Cloud Storage bucket in customer-owned storage, a feature of Enterprise Frontier Safeguards (beta). Only records that no workspace has ever used can be deleted. Detaching the bucket from every workspace doesn't clear the error, because the status stays `active` or `draining` after the last detach. The next step is to contact your Anthropic account team.